**Why an on-disk managed settings file can be mostly ignored in Claude Desktop**

An administrator may deploy a managed settings file to a computer and find that most of it has no effect in Claude Desktop's Code tab. This is the default once settings pushed from the admin console arrive, which happens when the session uses Anthropic's API and signs in with an eligible login. Otherwise the deployed file applies. These rules describe Claude Desktop's local sessions, meaning Claude Code sessions running on the machine itself.